# Choosing a First Context-Management Strategy on the Claude API

A long-running agent on the Claude API accumulates messages, reasoning and tool results in its context window. Three first-party features reduce that load, and a rough mental model separates them by what they do to the window.

**If the whole conversation has grown too large, start with compaction.** Compaction compresses the entire window into a summary. It is lossy by design. Its identifier is `compact_20260112`, and it needs the beta header `compact-2026-01-12`.

**If old tool output fills the window, start with tool-result clearing.** Clearing works inside the window and drops stale data that the agent can fetch again, such as file contents. Its identifier is `clear_tool_uses_20250919`, and it needs the beta header `context-management-2025-06-27`.

**If knowledge is lost when a session ends, start with memory.** The memory tool moves information out of the window so that it survives across sessions. Its identifier is `memory_20250818`, it needs no beta header, and the developer implements the storage backend.

Turning on all three at once has a cost, because every layer brings its own configuration to tune and its own interactions to understand. The Claude Cookbook on context engineering (March 20, 2026) therefore recommends beginning with the single feature that matches the bottleneck you actually observe.

Observing a bottleneck takes measurement. The Python research agent in that cookbook keeps a record for each session: the token trajectory as (turn, total context tokens) pairs, the compaction and clearing events, the number of calls per tool, the file reads by turn, and a `hit_limit` flag that is True when the session stopped because it hit the context window. Collecting the same data for your own agent gives you evidence for the choice.